`"<plugin>" was not installed: it would share its folder with "<other>"` is a Claude Code refusal, which can also read `would share its saved data with`. It can come from `claude plugin install`, `/plugin`, or an install suggestion in a session. The two plugin ids map to one folder on disk because they are identical once `.` and `@` are written as `-`. On macOS and Windows, ids that differ only in capitals collide too. The plugin that is already installed keeps its files.